**Review notes: a draft eval for a Claude skill**

A learner in the Claude Academy course AI Fluency for Scientists (beta) built a Claude skill that flags errors in documents, then drafted an eval for it. An eval lists what a good output has and what a pass looks like.

```
1. The error is real. Pass: it seems wrong.
2. The error matters. Pass: it is important.
3. The error is a mistake. Pass: it probably wasn't intended.
```

**Structure.** Three attributes with a pass line each is the right starting size, and the learner was right to write it personally.

**Line 1.** "Seems wrong" invites different grades. The course's example eval, which graded each error flagged by an AI reviewing clinical trial documents against seven criteria, passes this check only when the document's own text proves the error, as when two sample sizes conflict.

**Line 2.** The clinical trial version names what must change on correction: the rule for declaring success, the stated statistical power, or the width of the confidence intervals.

**Line 3.** State the failing cases. In the example, a flag fails if the document explains the choice or a careful author could reasonably have made it deliberately.

**Next step.** Ask Claude for a critique with the course's prompt:

```
Here is an eval I wrote for my [name of your skill] skill:

[your eval]

How would you improve it? Point out any line that two people could grade differently, and anything important I left out. Suggest changes, but don't rewrite it for me.
```

Treat the reply as advice. The learner picks which suggestions to take, edits the eval, and keeps the final say on what counts as good.